On the third message of a test chat, Jun's recipe assistant stops answering and the Claude API returns a 400 error. The app uses Claude Opus 5.6, and the first two messages worked. Looking through his code, Jun finds a step that rewrites the system prompt (the app's instructions to Claude) whenever a user mentions a new ingredient.

That rewrite is a likely cause. An app saves Claude's thinking as part of each reply and sends it back with the conversation. If the app changes an earlier message, the system prompt or the tools (functions that Claude can use), the saved thinking no longer matches the conversation. On some models, including Claude Opus 5.6, the API can then return a 400 error instead of a reply. Jun removes the rewrite and keeps all three the same for the length of each conversation.